`cargo add anthropic` installs Anthropic's beta Rust SDK for the Claude API. The SDK is async only, so the setup adds `tokio` next to it with the `macros` and `rt-multi-thread` features. Rust 1.94.1 or later is required, along with a C compiler.

```bash
cargo add anthropic
cargo add tokio --features macros,rt-multi-thread
```

Projects that call the Admin API need one more command, which turns on the crate's `admin` feature: `cargo add anthropic --features admin`.